Get your Google Cloud organization admins involved when a linking command from the Verification Portal for Claude Platform fails with “do not belong to a permitted customer”. They need to permit the project to grant a role to the verifier service account that Anthropic's command names. Some policies accept only entire organizations, and for those your Anthropic account team supplies the ID. Rerun the command afterward, allowing as long as 15 minutes for the change to reach the domain-restricted sharing policy.